Telling an applicant "We've decided to go with candidates who have more experience" is false when that applicant has more experience than the person hired, and the applicant may be able to find out. A true, useful alternative reads: "The 608 Universal is what ruled it out for this role. If you get it, send me a note." Kindly giving no reason is also honest. Anthropic's hiring-screener skill, part of the small-business plugin, accepts those two options and rejects made-up reasons, which circulate in a mid-size town and provoke needless disputes.